**Q: Our certificate profile fills in `ExtendedKeyUsage` with a purpose meant for a different system. Can I reuse that profile unchanged for the server certificate on our Claude Enterprise MCP tunnel?**

Only if `serverAuth` is among the values that it writes. For a server certificate that you issue for the tunnel, the rule depends on whether the extension exists. If `ExtendedKeyUsage` is present, it must include `serverAuth`. If the certificate has no such extension, this particular requirement has nothing to check.

Your profile adds the extension, so the condition is triggered. Inspect what it produces, and add `serverAuth` to the list if it is missing. A certificate whose `ExtendedKeyUsage` holds only the other purpose does not meet the tunnel's server certificate requirements.